The Golden Hour theme, part of the theme-factory skill in Anthropic's anthropics/skills repository, defines a palette of four colors, each given as a name and a hex code:

- Mustard Yellow: `#f4a900`
- Terracotta: `#c1666b`
- Warm Beige: `#d4b896`
- Chocolate Brown: `#4a403a`

These four values make up the whole color palette that the Golden Hour theme file lists.